An engineering manager named Olu is deciding whether his team can use Claude Code on their main repository. He has two worries: Claude might make a bad edit, and Claude might run something nobody agreed to.

Claude Code has two safety mechanisms, and each answers one worry. Checkpoints let you undo file changes: Claude Code snapshots the files Claude edits, and pressing `Esc` twice rewinds to a previous state. Permissions control what Claude can do without asking, through a permission mode (Auto, Manual, Accept edits or Plan) and permission rules.

Olu needs both, because checkpoints only cover file changes. Actions that affect remote systems such as databases, APIs and deployments can't be checkpointed, so his team controls those with the permission mode and permission rules.